**Q: Could someone show me a full, working `ant` command that sends Claude a message inside a particular workspace? I keep piecing it together from fragments.**

Use `ant messages create` with the workspace ID, the model, a token limit and the message:

```bash
ant messages create \
  --workspace-id wrkspc_01... \
  --model claude-opus-5-6 \
  --max-tokens 1024 \
  --message '{role: user, content: "Hello, Claude"}'
```

Replace `wrkspc_01...` with your own workspace ID, which must have the `wrkspc_...` form. This example targets `claude-opus-5-6`, sets `--max-tokens` to 1024 and sends one user message. Specifying the workspace matters when you authenticate with a personal or service account API key scoped to the organization. You can drop the flag if `ANTHROPIC_WORKSPACE_ID` is already set, because the CLI reads that variable automatically.